A lab manager shares a GPU allocation with two other groups. She plans to submit several protein design jobs at once and assumes that any extras will simply wait their turn at no cost.

The cluster README for Binder Gauntlet, the miniprotein binder design plugin in Anthropic's anthropics/life-sciences repository, lists "A GPU quota you know" among the things Route B needs on Kubernetes. Route B runs each GPU step as a batch job. Jobs beyond the quota sit in the `Pending` state, and a Job's deadline counts that waiting time, so time spent queued comes out of the time the Job is allowed. Under the README's session rules, every Job carries an `activeDeadlineSeconds`, and several jobs run at once only up to the GPU quota that the user states. She should learn her quota before the run begins.